**How can I tell whether a workspace limit is about requests or tokens? I'm looking at `limits` in `anthropic_workspace_rate_limits`.**

Read the `type` attribute. In this data source from the Anthropic Terraform provider, `type` is a String that names the limiter type, meaning the quantity being limited. Two examples are `requests_per_minute` and `input_tokens_per_minute_cache_aware`.

It is one of four read-only attributes on every element of `items.limits`. The remaining three are `value`, the workspace's number for that limiter type; `org_limit`, the organization-level number for the same type; and `source`, which says where `value` comes from.